**Briefing: the four guardrails of the tres-cost-basis skill**

The tres-cost-basis skill, part of the TRES Finance plugin for Claude Code, manages how an organization's crypto assets are costed. Much of its work consists of mutations, the GraphQL operations that write data to TRES Finance. Four guardrails govern how Claude is told to handle them.

**Confirmation comes before any write.** Claude is always to get the user's confirmation before it executes a mutation. The examples given are a strategy change, a reevaluation, spec-ID rules (which pick the exact acquisition lot used for a disposal), a bulk fiat edit and triggering a calculation.

**Changes need a recalculation.** A new strategy, reevaluation, spec-ID rule or fiat edit has no effect until cost basis is calculated again. After each such configuration change, Claude is told to remind the user of that.

**A locked period explains some failures.** If a mutation fails with a "locked period" error, its timestamp lies inside a locked accounting period. Claude's instruction is to tell the user so and to say that the period may have to be unlocked first.

**Status is checked before a run.** Ahead of triggering a recalculation, Claude is to look at the current calculation status. Should it already show `IN_PROGRESS`, the user is told that the calculation is still running.

In a typical strategy change, these apply in sequence: Claude asks for confirmation, runs the mutation, explains a locked-period failure if one occurs, reminds the user to recalculate, and checks the status and confirms again before starting that calculation.